JSON format is the machine-readable output option described in the Node/TypeScript MCP server guide of the mcp-builder skill, in Anthropic's anthropics/skills repository. A tool answering in JSON is told to return complete, structured data suitable for programmatic processing, to include all available fields and metadata, and to use consistent field names and types. The guide addresses v1 of `@modelcontextprotocol/sdk` and is only for projects already on that version.